Reframing a proposed mark, or accepting its descriptiveness bar and planning for secondary meaning over time, are the options given when a first-pass trademark triage flags a knockout issue, meaning an intrinsic bar such as descriptiveness. Attorney review comes before the mark is adopted. This guidance is the knockout bucket of next steps in `/ip-legal:clearance`, a skill of the IP Counsel plugin (ip-legal) in Anthropic's claude-for-legal GitHub repository.